AWS Data Analytics is a plugin listed in the Claude plugin marketplace, at claude.com/marketplace/plugins/aws-data-analytics. Its listing sums it up in one line: "Data lake, analytics, and ETL workflows with S3 Tables, AWS Glue, and Athena." That summary names three kinds of work, which are data lakes, analytics, and ETL (extract, transform, load), and pairs them with three AWS services, which are S3 Tables, AWS Glue, and Athena.